The inventory lookup that Mei built for a furniture wholesaler queries several slow warehouse systems in turn, and on a busy day it takes minutes to finish. She needs to know how long Claude waits for an answer.

The lookup is a tool on an MCP server, which Claude users see as a connector, and the wait is governed by the tool call timeout. In claude.ai and Claude Desktop, the timeout is 240 seconds per tool call, which is four minutes for each call. In Claude Code, the tool call timeout is configurable with `MCP_TOOL_TIMEOUT`. The wholesaler's sales staff work in claude.ai and Claude Desktop, so Mei should keep each lookup within 240 seconds. Her teammates who call the same tool from Claude Code can adjust the timeout there with `MCP_TOOL_TIMEOUT`.